**Controlling how sessions start when model discovery fills the picker**

Some deployments of Claude Desktop on third-party (3P) leave `inferenceModels` unset and, where the provider and credential kind support it, let model discovery build the picker from the provider's own model list. An administrator there still controls how conversations begin, with no need to write out a list first. To set the default model's starting effort level, use `defaultModelEffort`. To make each new chat, task, and Code session open on the default model, set `alwaysStartWithDefaultModel` to `true`.